The `claude-api` skill received updated guidance on refusals in Claude Code 2.1.282. According to the updated skill, mid-stream refusals bill at normal rates, and pre-output refusals count against rate limits. For how pre-output refusals are billed, the skill links to the documentation titled "How refusals are billed."